A data analyst noticed that a nightly job drops rows, and the symptoms are now described in a Slack thread. The engineer who picks it up is tempted to tell Claude only "fix this", which leaves open which codebase is meant and what finished work should look like.

The Claude Tag starter prompt for fixing a bug settles both points by naming the repository and the deliverable:

```text
in acme/data-pipeline, reproduce the bug in this thread, fix it, and open a draft PR
```

Here `acme/data-pipeline` is the repository, which the engineer swaps for his own, and the draft pull request is the deliverable. The prompt also sets an order of work: reproduce the bug first, then fix it. He sends it to Claude in the Slack thread that describes the bug, since the words "this thread" point there.